Claude Tag handles hosting thread by thread. Every Slack thread gets a Claude Code session, which runs either in a sandbox that Anthropic operates or in the environment the organization pins. The session works under an agent identity of its own. A team building its own Slack bot on the Claude API would instead have to write and host that software itself.